**Decision Guide: Which Account Should Receive Your Claude Science App Work?**

Adding work from the standalone Claude Science desktop app uploads a copy to whichever Claude account and organization you're signed in to, and leaves the originals in place. The procedure is always the same: on the computer where you used the app, quit it fully (closing the window isn't enough), open claude.ai/move-claude-science, choose the **orgs** folder inside your Claude Science folder, pick projects, and review what comes with them. The sign-in is the decision that matters when you used more than one account or organization on that computer.

**Do you want your memories?** Sign in to the account and organization you used them with. Memories about you don't travel with work added from another account or organization.

**Do you want the websites you allowed?** On Pro, Max, or Ultra, you add these the same way, by signing in to the account and organization where you used them. They don't come along otherwise.

**Did you publish skills under the other account or organization?** Those don't come with its work either.

**Do you only need the projects in your current account?** Work from another account or organization on the same computer can be added, with limits:

- Some organizations' work can't be added to a different one.
- Work from a Team or Enterprise organization you've left may not be addable.
- The same goes for a Team or Enterprise organization you use with a different login.

**Are you permitted to move it?** The copy follows the settings of the account or organization that receives it, so confirm that you're allowed to move the work before you add it.